**`claude_project_document_updated`**

The `claude_project_document_updated` activity (object `ClaudeProjectDocumentUpdated`) appears in Claude's Compliance API feed, `GET /v1/compliance/activities`, when the content of a document in a Claude project was replaced in place. Two IDs are required: `claude_project_document_id` for the document whose content changed and `claude_project_id` for the project that contains it. The record can also include `filename` and `inference_hooks_not_checked_reason`, the latter explaining why the new content was stored with no verdict from the Inference hooks endpoint. Both of these are optional.